**Q: For a debug panel I want to show each query Claude typed next to what came back, plus a total. What do I join on?**

Join on the tool call's ID. In a Claude API response that uses the web search tool, each query sits in a `server_tool_use` block with an `id`, and the `web_search_tool_result` block that follows carries the same value in `tool_use_id`:

```json
{
  "type": "server_tool_use",
  "id": "srvtoolu_01WYG3ziw53XMcoyKL4XcZmE",
  "name": "web_search",
  "input": {"query": "claude shannon birth date"}
}
```

The matching result block has `"tool_use_id": "srvtoolu_01WYG3ziw53XMcoyKL4XcZmE"`. Display `input.query` beside that block's `content`. For the total, read the response's `usage` object, where `server_tool_use.web_search_requests` holds the number of searches; a response with one search reports `"web_search_requests": 1`.